A brand manager's company has a new logo. She wants a script that adds the new backdrop images people show behind themselves in Zoom calls to the company account and clears out the old ones.

Zoom calls these virtual background files, and they fall under the Zoom Account "Accounts" endpoints in the granular OAuth scopes reference of the partner-built Zoom plugin, kept in Anthropic's knowledge-work-plugins repository. That reference names the scopes, or permission strings, for each call:

- Upload virtual background files: `account:write:virtual_background_files:master`, `account:write:virtual_background_files:admin`
- Delete virtual background files: `account:delete:virtual_background_files:master`, `account:delete:virtual_background_files:admin`

Uploading uses the `write` action and removal uses the `delete` action, so swapping old images for new ones involves a scope from each line. Both endpoints are also listed a second time with only the `:master` scope.